# CMEK external key activities in the Compliance API

The Compliance API on Claude Platform exposes an activity feed at `GET /v1/compliance/activities`. Four of its activity types follow a CMEK (customer-managed encryption key) external key config, a config for a key backed by a key management service (KMS) provider. They are `org_external_key_created`, `org_external_key_updated`, `org_external_key_validated` and `org_external_key_deleted`. All four include `external_key_id`, a string holding the config's tagged ID, so grouping on that field gathers the history of one config.

**Creation.** An `org_external_key_created` activity names the KMS provider behind the key in `provider`. The possible values are `"aws"`, `"azure"`, `"gcp"` and `"unspecified"`. The optional `user_profile_id` gives the tagged ID of the user profile that the key is bound to, and it is null for a key with no such binding.

**Change.** An `org_external_key_updated` activity may carry an `updates` array. In each entry, `type` identifies the config field that changed: `"display_name"`, `"geo"`, `"provider_config"` or `"unspecified"`. Two strings, `previous_value` and `current_value`, accompany it.

**Validation.** An `org_external_key_validated` activity means that the config was validated against the customer's KMS. The activity is recorded for failed checks as well as passed ones. Its `validation_result` reports how the encrypt/decrypt roundtrip came out: `"success"`, `"failure"` or `"unspecified"`.

**Deletion.** An `org_external_key_deleted` activity records that a config was deleted. Apart from the general fields (`type`, `actor`, `id`, `created_at`, `organization_id` and `organization_uuid`), it carries only `external_key_id`. To learn which provider backed a deleted key, look up the creation activity with the same ID.